Receiving 720P video from everyone who joins is handled with a loop in the Zoom Video SDK Linux bot example of the Zoom plugin (anthropics/knowledge-work-plugins). For each index below `GetCount()`, the bot takes a user from the `IVideoSDKVector<IZoomVideoSDKUser*>` via `GetItem(i)`, gets the raw-data pipe with `GetVideoPipe()` and subscribes:

```cpp
IZoomVideoSDKRawDataPipe* pipe = user->GetVideoPipe();
pipe->subscribe(ZoomVideoSDKResolution_720P, videoDelegate);
```

This loop runs in the delegate's `onUserJoin` callback.